Recurring schedules for Managed Agents are currently limited to one kind: cron. The types are nonetheless built as discriminated unions, that is, sets of variants distinguished by a tag. In the beta Deployments API of the Claude API, the params form of a recurring schedule is `BetaManagedAgentsScheduleParams`, and the form that also carries computed runtime timestamps is `BetaManagedAgentsSchedule`.